**Q: I put our SSH allowlist in Claude Code's managed settings, so nothing a user does in Claude Desktop can override it. Am I right?**

Not until a Claude Desktop managed profile governs the device's configuration. Before that, the user chooses which configuration the app uses. An `sshHostAllowlist` from another organization's admin console, or from a bootstrap server that your organization doesn't run, can then take priority over the list in Claude Code's managed settings. To control which configuration applies, deploy a machine-scoped Claude Desktop profile that sets `forceLoginOrgUUID` and holds your inference provider or bootstrap keys, or configure the provider in the admin console. Be aware that the app then stops reading the configuration that users applied.